`isLocalDevMcpEnabled` set to `false` gained a wider reach in Claude Desktop v3.1623.0 (2026-10-20) for third-party (3P) deployments. It began also stopping local MCP servers from plugins (including the organization's marketplaces), from Claude Code's `managed-mcp.json` if they use `${VAR}`, and, in Code, from Claude Code's own configuration files. Remote servers and org-plugins directory servers still run. Version v3.1623.4 (2026-10-22) narrowed the `managed-mcp.json` case: a server that uses `${VAR}` only in its `env` values runs, while one with a variable in its command or arguments is stopped.